**Which of our Claude Platform workspaces really need a Case bucket?** *We have three under Enterprise Frontier Safeguards: plain API calls, one that attaches a user profile to messages, and one running Claude Managed Agents sessions.*

A Case bucket is storage in your own cloud account for readable Safety Cases and Transcripts, and the answer differs for each workspace:

* **Plain calls:** The bucket is optional on Claude Platform. Without one, keep the Compliance API on, or the workspace gets no Safety Cases.
* **User profiles:** The bucket is needed. Messages sent with a user profile yield no Safety Cases without it.
* **Claude Managed Agents sessions:** Anthropic recommends a bucket, because otherwise you can't review some of a session's flagged messages.

Enterprise Frontier Safeguards is in beta, and the optional status is specific to Claude Platform.